Getting new hires to their first shift sooner is the target of one workforce operations effort at Advantage Solutions. To compress that timeline, the company is redesigning how it communicates with people it has just hired. The redesign draws on two resources together: Tenex, the AI transformation firm that Advantage works with, and Anthropic's Claude Code. Anthropic's case study describes this work as in progress.